`matter-briefing`, a skill in the litigation-legal plugin of Anthropic's claude-for-legal repository, states its purpose in terms of speed and scope. It aims to give counsel a clean read on one matter "in the time it takes to walk to a conference room." Four elements make up that read: the current posture, what's changed, what's next, and what's worth reconsidering.